A connector tool name shaped like `{prefix}_{32-hex}` in an Anthropic RBAC Role's permissions has been server-encoded. Encoding is triggered when the tool's published name collides with a reserved form or uses characters outside `[a-zA-Z0-9_-]`. The result is stable and combines a hash with a shortened readable prefix, and the original name cannot be recovered from it. In the public-beta Anthropic Terraform provider, the field that follows this rule is `connector_tool.tool_name` of `anthropic_rbac_role_permissions`.